A designer named Noor uses a purple-on-dark palette in her editor and would like the Claude Code interface to match. Several coworkers have asked for the same colors, so she wants to share them in the team's plugin.

A Claude Code plugin can include color themes for the Claude Code interface. Each theme is saved as `themes/<slug>.json`, with fields such as `name`, `base` and `overrides`:

```json
{
  "name": "Dracula",
  "base": "dark",
  "overrides": {
    "claude": "#bd93f9",
    "error": "#ff5555"
  }
}
```

This file uses `dark` as its `base` and overrides the `claude` and `error` colors. In a plugin called `my-plugin`, it appears in `/theme` under its `name`, `Dracula`, marked as from `my-plugin`. After saving the file, Noor runs `/reload-plugins` or starts a new session so that Claude Code loads it.